**Decision guide: should a third-party Claude Desktop deployment list models in `inferenceModels`?**

Claude Desktop v18.19841.1 (2026-12-01) changed the model defaults in third-party (3P) deployments. The `inferenceModels` setting lists models for a deployment, and an entry's `anthropicFamilyTier` field decides whether the new meaning of `sonnet` or `opus` applies. The choice depends on the provider.

| Provider | What the release did | How to override it |
|---|---|---|
| Vertex AI | `sonnet` moved from Sonnet 4.5 to Sonnet 5.5 | An entry with `anthropicFamilyTier` set to `sonnet` |
| Foundry | `sonnet` moved from Sonnet 4.5 to Sonnet 5.5, and `opus` moved from Opus 4.6 to Opus 5.5 | An entry with `anthropicFamilyTier` set to `sonnet` or `opus` |
| Bedrock | `sonnet` still meant Sonnet 4.5 | No alias change to override |

**If you add a `sonnet` tier entry,** it should name a current Sonnet that your account serves.

**If you use Foundry with no `inferenceModels`,** new sessions started on Sonnet 5.5 from this release. An older Code conversation that says the model isn't available needs `/model default`.

**If you use Amazon Bedrock with an API key or credential helper and no `inferenceModels`,** new sessions with no saved model began to start on a geographic profile, such as `eu.`, where AWS lists one. AWS charges more for that profile, under a separate quota. List `global.` IDs in `inferenceModels` to keep `global.`.

**If the model has a 1M-token context window,** Claude Code in the Code tab began to auto-compact a long session near 400K tokens, with a notice that said so. To keep 1M for that model, type:

```
/autocompact 1m
```